**Sending a 6000×1000 panorama to Claude**

*Wide shelf panoramas, Claude API. What caps the size?*

For a shape that elongated, the edge limit does. Claude allows neither side of an image to exceed 1,568 px on standard-resolution-tier models or 2,576 px on high-resolution-tier models. Your 6000×1000 panorama, with its aspect ratio kept, comes out at 1568×261 on the standard tier and 2576×429 on the high-resolution tier.

Don't carry that rule over to ordinary pictures. The edge limit determines the final size only for elongated images such as panoramas or tall phone screenshots. Nearly all other photos and screenshots are sized by a second limit, the visual token budget: 1,568 tokens on the standard tier and 4,784 on the high-resolution tier.